While Claude runs her test suite, a frontend developer named Hana scrolls up in the VS Code integrated terminal to reread an earlier answer. The scroll position jumps to the top, and the screen flashes each time more tool output streams in. Her colleague sees the same thing in tmux.

Both symptoms are what fullscreen rendering in the Claude Code CLI addresses. This research preview is an alternative to the classic renderer that sends less data to the terminal on each update. The improvement is most noticeable in terminal emulators where rendering throughput is the bottleneck, and the VS Code integrated terminal, tmux, and iTerm2 are examples of those.

Hana and her colleague each run this inside a Claude Code conversation:

```text
/tui fullscreen
```

Claude Code saves the choice and relaunches into fullscreen.